Designated groups in the Support contacts setting are how a Claude Enterprise organization grants additional users access to Anthropic's human support team. To extend human support to more people, such as a central IT team, designate them in a group through organization settings. Members of that group can reach human support while the feature is turned on.